**Better cache hits after a reasoning fix**

After removing an edit that was costing a Sonnet 5.5 agent its reasoning, a team will usually see cache-hit numbers improve too. Most changes to already-sent content, though not necessarily all, both restart the Claude API prompt cache and invalidate later `thinking` blocks. The link works in the other direction as well: if history only ever grows by appending because of caching, no further price is paid. The reasoning side of this pairing is preserved thinking, present on Sonnet 5.5 and later among other models.